**`ANTHROPIC_AUTH_TOKEN` can displace the Google Cloud credential in `ant`**

`ANTHROPIC_AUTH_TOKEN` ranks above the `ant` CLI's settings for Claude Models on Google Cloud (Anthropic managed), and so do `ANTHROPIC_API_KEY` and `ANTHROPIC_PROFILE`. Any of them may explain why `ant auth status` names something other than `Google Cloud` as the active credential.

```bash
unset ANTHROPIC_AUTH_TOKEN ANTHROPIC_API_KEY ANTHROPIC_PROFILE
ant auth status
```

Commands must also drop `--profile`, `--api-key-stdin` and `--auth-token-stdin`, since each flag outranks the Google Cloud settings too. Anthropic's Workload Identity Federation variables have the same effect. Use `ant` 1.43.0 or later.